**Does `url_policy=None` switch URL checking off?**

*My config loader sometimes yields `None` for the URL policy in the beta browser toolset of Anthropic's Python SDK. I assumed that meant "no restrictions."*

It means the opposite. With `url_policy=None`, the SDK refuses every `navigate` to a URL. That way, a `None` read from configuration can't accidentally leave URLs unchecked. The TypeScript SDK treats `urlPolicy: null` the same way.

In TypeScript, `undefined` behaves differently from `null`. It leaves the option unset, which is the same as not passing it. Without a URL policy (the function that allows or refuses each `navigate` URL), the SDK checks no URL.